**Q: I told a hiring manager that I completed a Claude Academy course. Is there some way she can check that the badge is real, instead of taking my word for it?**

Send her the badge's public verification link. Every Claude Academy completion badge, the badge issued for passing a course's quizzes, comes with one. You can share it anywhere, and whoever has the link can confirm that the badge is genuine. The verification page also shows the date of issue.

Your badges are listed on the Your learning page at academy.claude.com. The link survives a change to the name on the badge, but it stops working if you have support delete the badge.